**What does a tool definition for Claude on Amazon Bedrock look like? Where does my JSON schema go?**

Everything sits inside a `toolSpec` object with a `name`, a `description` and an `inputSchema`. The JSON schema itself is nested one level deeper, under the `json` key of `inputSchema`. In Python:

```python
schema = {
    "toolSpec": {
        "name": "article_details",
        "description": "Extracts key information from an article",
        "inputSchema": {
            "json": {
                "type": "object",
                "properties": {
                    "title": {
                        "type": "string",
                        "description": "The title of the article"
                    }
                },
                "required": ["title"]
            }
        }
    }
}
```

The schema under `json` declares `"type": "object"`, lists each field in a `properties` map with its type and description, and names the mandatory fields in a `required` list. When the tool is used for structured output, these properties define the shape of the data Claude returns.